**Decision guide: choosing the next command for an unready MCP tunnel pod on Kustomize**

A Claude Enterprise MCP tunnel applied with Kustomize follows the Helm instructions wherever Kustomize has none of its own, as do Argo CD and plain `kubectl apply` installs. Those instructions assume `values.yaml` and the name `mcp-tunnel`; replace the name throughout if yours differs. A research preview tunnel must be on release 3.0.0 or later.

Pick a new pod that isn't Ready and read its status.

**Is it `Running`?** Two causes need checking: a tunnel client that never connects, and a tunnel at capacity. For the first, run the client's diagnostic command:

```bash
kubectl -n mcp-tunnel exec <pod> -c tunnel-client -- \
  /tunnel-client doctor --config /etc/tunnel-client/config/tunnel-client-config.yaml
```

Every other status is handled as a rollout that doesn't finish, using the questions below.

**Is it `Init:Error` or `Init:CrashLoopBackOff`?** Read the `check` container with `kubectl -n mcp-tunnel logs <pod> -c check`. A certificate error leads to the causes of `tls handshake failed`. For other errors, correct the named value and apply the change.

**Is it `CrashLoopBackOff`, with no `Init:` prefix?** Read two logs, then correct the named value and apply the change:

```bash
kubectl -n mcp-tunnel logs <pod> -c tunnel-client --previous
kubectl -n mcp-tunnel logs <pod> -c mcp-proxy --previous
```

**Is it a status with no dedicated fix?** `Pending`, `Init:0/1` and `CreateContainerConfigError` each have their own. For the rest, `kubectl -n mcp-tunnel describe pod <pod>` names what to correct before you apply the change. The same command helps after a hook error when the setup Job's pod never started.